Suppose you step away in the middle of a task with Claude and want a teammate to be able to continue it, or you suspect someone else knows a detail you are missing. Starting the thread in a public channel makes both possible in Claude Tag. Colleagues who see it can reply with added context or a fix, or take the task forward, and each reply is read by Claude.